**What replaces `handoffs=[...]` when porting to the Claude Agent SDK in Python?**

Subagents replace it. Define each specialist from your OpenAI Agents SDK app with `AgentDefinition`, then pass them by name in the `agents` dictionary of `ClaudeAgentOptions`:

```python
from claude_agent_sdk import AgentDefinition

approver = AgentDefinition(
    description="Approves expenses under policy limits.",
    prompt="You approve expense submissions that are within policy.",
    tools=["mcp__expense__check_policy"],
)
escalator = AgentDefinition(
    description="Escalates over-limit expenses to a manager.",
    prompt="You escalate over-limit expenses.",
    tools=["mcp__expense__check_policy"],
)

triage_options = ClaudeAgentOptions(
    mcp_servers={"expense": policy_server},
    allowed_tools=["Agent", "mcp__expense__check_policy"],
    agents={"approver": approver, "escalator": escalator},
)
```

`policy_server` is the app's in-process MCP server, which holds the `check_policy` tool. Expect one behavioral change: the orchestrating agent delegates through the `Agent` tool, gets results back and keeps control, whereas an OpenAI handoff lets the specialist take over.